**A secret header for an OpenTelemetry collector in a mixed fleet**

An OpenTelemetry collector that expects a secret header from Claude Desktop 3P gets it from a script installed on each device. Only one path fits in the Enterprise Admin Console setting for that script, which matters when some users are on Windows and need a different location. Those users get their path through a permission policy, a per-group override, created for the Windows group. Both the organization-wide value and the policy's value go in **OTLP headers helper script**.